**SDK first, request second: identifying this path on Google Cloud**

An engineer finds Claude models in Model Garden and wants them billed as Agent Platform usage, with rate limits that Google Cloud manages. No Anthropic organization is part of this arrangement. The work opens with installing the Anthropic SDK for the engineer's language, followed by an initial call to an Agent Platform prediction endpoint whose URL ends in `:rawPredict` or `:streamRawPredict`. Google Cloud credentials, including Application Default Credentials, authenticate that call. These two steps, SDK installation and then a first request, are how a developer starts with Claude Models on Google Cloud (Google managed).